**How to let a Python browser agent attach a file and fetch a report**

The task is to upload a spreadsheet to a web form and download the resulting report, using the beta browser toolset in Anthropic's Python SDK with a browser on the same filesystem as the SDK process.

**Step 1: prepare two directories.** Put only the task's files in `/task/uploads`. Create `/task/downloads` yourself with mode `0700` and mount it `noexec,nosuid,nodev`. Other tools that Claude can call, such as a shell or a file tool, must not be able to reach it.

**Step 2: turn uploads on.** `file_upload` starts disabled, and with no `file_policy` any upload naming a path or a document ID is refused. Your driver class, `MyBrowser`, has to implement the member. It also needs `confirm`, a callable that approves or refuses each call:

```python
import json
from anthropic.tools.browser import BetaConfirmContext, BetaLocalFilePolicy

def confirm(context: BetaConfirmContext) -> bool:
    if context.member != "file_upload":
        return True
    page = json.dumps(context.tab_url, ensure_ascii=True)
    detail = json.dumps(context.input.to_dict(), ensure_ascii=True)
    return ask_user(f"Allow file_upload on {page}?\n{detail}")

browser = MyBrowser(
    backend,
    configs={"file_upload": {"enabled": True}},
    confirm=confirm,
    url_policy=url_policy,
    file_policy=BetaLocalFilePolicy(
        upload_roots=["/task/uploads"],
        download_dir="/task/downloads",
        expose_download_paths=False,
    ),
)
```

`ask_user()` is your prompt to a person, `url_policy` your check on `navigate` URLs, and `backend` the browser being driven.

**Step 3: decide whether the path is reported.** With `expose_download_paths=False`, the state report omits the download's `path`. The SDK includes it only when the option is true and the file is inside `download_dir`.

**Step 4: leave the report alone.** Don't read the downloaded file into the conversation or run it until a person decides to.